**Worked example: one coding session, turn by turn, with message threads**

Consider a coding agent that calls Anthropic's Messages API and may make hundreds of requests before its session ends. In the ordinary pattern, every request repeats all earlier messages and tool results. When the conversation has reached hundreds of thousands of tokens, that repetition adds time before Claude starts to answer. Message threads, which Anthropic announced in public beta on November 2, 2026, reduces this time to first token (TTFT). With the `thread` parameter added to its requests, the agent's session runs as follows.

**Request 1.** The agent sends the full conversation. This starts a thread, and the response has an ID.

**Between turns.** Anthropic holds the thread in memory. It is encrypted there and is not written to disk.

**Request 2.** The agent has something new to report. It sends only the new messages, together with the ID of the response to request 1.

**Request 3 and onward.** Each request follows the same pattern, carrying the new messages and the ID of the response just before it.

**A long pause.** If 5 minutes pass after the last request, the thread expires, and the agent's next request contains the full conversation and starts a new thread.

Requests 2 and 3 are smaller than they would be without the feature, but the token count is not. Claude reads the entire conversation on each turn, so token usage stays the same.